**My request to archive an environment came back as a 400. How can I tell what went wrong, and what codes should I expect?**

Look at `error.details.error_code` in the response body. For the Claude API's beta Archive Environment endpoint, `POST /v1/environments/{environment_id}/archive`, two specific codes are documented, and both arrive with HTTP status 400: `claude_code_key_creator_not_member` and `organization_on_hold`. Since they share a status, the number 400 alone won't tell them apart, and you need to read the `error_code` value. Those two aren't the full set of possible failures, though. Any Claude API method can also return the general HTTP errors, so your error handling should cover those in addition to the two endpoint-specific codes.